An IT administrator keeps an inventory of every integration her colleagues connect to Claude. The sales team has asked for a contact data service, and she needs to record exactly which tools it exposes.

For the RocketReach connector in the Claude marketplace, there are nine tools:

- `account`
- `check_person_status`
- `company_lookup`
- `company_search`
- `person_lookup`
- `person_search`
- `ping`
- `profile_company_lookup`
- `email_verify`

The marketplace listing gives these names without describing each tool individually. It does describe what the connector as a whole is for: finding verified work emails, phone numbers and company data without leaving the conversation. She can enter the nine names in her inventory exactly as written, together with that overall purpose.